**How do I find out why my Claude fallback credit token isn't redeemed?**

*Token won't redeem on the retry. Any way to get the API to name the cause? Is it free to test?*

Send the token with `mode: "best_effort"` in a test, then read `reason` in the response. The test isn't free: that request is billed.

For context, fallback credit is the Claude API beta for retrying a refused request on another model without paying twice to cache the conversation. The response reports the outcome in `usage.fallback_credit.status`, and when that is `not_applied`, `reason` names the check that failed. A corrected retry can often still redeem the token within 5 minutes.